Timing requests with a stopwatch is how the developer of a furniture assembly chatbot has been guessing whether its long instruction catalog gets reused between calls to Claude Opus 5.6. The catalog sits in a system block marked with `'cacheControl' => ['type' => 'ephemeral']`, but response times are too noisy to prove anything.

The response reports prompt caching directly. In the Anthropic PHP SDK, the message's `usage` object carries two counters for verifying hits, one for input tokens used in creating the cache and one for input tokens read from it:

```php
echo "Created: {$message->usage->cacheCreationInputTokens}\n";
echo "Read: {$message->usage->cacheReadInputTokens}\n";
```

Printing `cacheCreationInputTokens` and `cacheReadInputTokens` for two requests that share the same catalog replaces the stopwatch. Tokens counted as read on the later request are the evidence of a cache hit.